`build_server`, imported from `storefront_mcp_server`, builds the storefront-mcp-server of `anthropics/commerce-agents` around your own backend and memory store. `MyStorefrontBackend` and `MyMemoryStore` below stand for classes that you write:

```python
from storefront_mcp_server import build_server

server = build_server(backend=MyStorefrontBackend(), memory_store=MyMemoryStore())
server.run(transport="streamable-http")
```

The function also takes a `ShoppingAgentConfig`, which holds caps and memory settings, and a `memory_write_filter`. The file `docs/safety.md` lists what the executor enforces.